**DMing @Claude in Slack: whose account does that use?**

Yours, provided that it's a one-to-one direct message and you have connected a Claude account. In that case the Claude Tag session runs on your individual claude.ai account and uses your personal connectors. That differs from Slack channels and group DMs that include Claude, where Claude acts with its own service accounts provisioned by an organization Owner. DMs may not be available to you at all, because an Owner can turn them off for the whole organization. This answer covers only users with a connected Claude account; DMs from members who haven't connected one are a separate case.